**Forwarding incidents that only arrive by webhook**

Rosa builds tooling for an on-call team. PagerDuty calls her server whenever an incident opens, and she wants an agent to react. She has no list of past changes to query, so she cannot write a function that asks "what changed since last time?"

The MCP Events extension (SEP-3415, Final, created 2026-10-05) covers this in its non-normative server SDK guidance with emit-only event types, meant for push-only upstreams. In the Python example, she sets `emit_only=True`, leaves out the check function, and emits once per upstream event:

```python
@server.event(
    name="incident.created",
    description="Fires when a new PagerDuty incident is created",
    emit_only=True,
    input_schema={ ... },
    payload_schema={ ... },
)
class IncidentCreated:
    pass

async def on_pagerduty_webhook(payload):
    server.emit(Event(name="incident.created", data={...}))
```

Clients that poll are still served, because the SDK answers them from its ring buffer of emitted events.